**I thought a customer's access token belonged to the customer, so an older one should work again once they relink to our app. Wrong?**

Wrong, yes. In Claude Platform OAuth linked billing (beta), an access token works only for the connection that issued it. Once that connection ends, a request using its token can get a 403 `user_profile_billing_not_authorized` or a 401 `authentication_error`, even after the customer links again. Switch to the new connection's access token.

If the connection status reads `connected` and requests are still refused, rule out an old token and a brand-new connection, which can take about 10 seconds after the code exchange. When neither explains it, send a refused request's ID to Anthropic support, or to your Anthropic account team if you have one.